**Security needs a few weeks to approve an outbound rule for `ssh.exe`. Can Claude Desktop's SSH remote sessions work on Windows in the meantime?**

Partly. Set `sshTransport`, the setting that chooses the SSH client, to `builtin` for Windows devices only. Claude Desktop then connects with its built-in SSH client instead of OpenSSH. The session's terminal stays blocked, because it runs `ssh.exe` with either client.

Scope the value with care. A value from a bootstrap server or the Enterprise Admin Console also reaches the macOS and Linux devices that it serves, and `builtin` switches those devices to the built-in client as well. If `sshClientPath` starts with `%LOCALAPPDATA%\`, remove `sshClientPath` when you choose `builtin`, or SSH connections fail.